**Following a Claude Code connection into AWS**

An HTTPS request from a Claude Code client first reaches an internal Application Load Balancer. Behind it is a container in private subnets, which is an EKS Deployment if the team chose Amazon EKS or an ECS service if it chose Amazon ECS on AWS Fargate. That container's image came from an Amazon ECR repository when it was deployed. The software inside is Claude apps gateway, as arranged in its example AWS deployment, which teams adapt to their own environments.